**Making two sets of administrator settings combine**

Anders manages laptops at an engineering consultancy. Claude Code policy reaches them through both a `managed-settings.json` file and a configuration profile, and Code sessions in Claude Desktop say that the organization's policy isn't fully applied. He edited the file alone and the message stayed.

The fix is the Claude Code key `parentSettingsBehavior`. When a device's Claude Code managed settings come from a `managed-settings.json` file, a configuration profile, a registry policy, or server-managed settings, set `parentSettingsBehavior` to `"merge"` in each one that holds Claude Code policy. Claude Code reads the key only from the highest-priority one that the session uses, so a change in a lower-priority place isn't read.

Anders sets it in both the file and the profile. This fix doesn't cover a `policyHelper`, because Claude Code never merges Claude Desktop's values with a helper's output.